**Q: I've been working in a Claude Code terminal session for an hour and need to leave. I assumed `--teleport` works in both directions, so how do I push this session up to the cloud?**

From the Claude Code CLI, you can't. Session handoff there is one-way: `--teleport` pulls a cloud session down into your terminal, but an existing terminal session can't be pushed to the cloud. Running `claude --cloud` with a task description doesn't move your session either, because it creates a new cloud session for the current repository.

The Desktop app does have a local-to-cloud path. For a local session in its Code tab, open the session menu and select **Continue in cloud** to send that session to the cloud.